**Q: Our support agent on the Claude API has a line saying "verify twice" before answering. It's two words. How could that matter for the bill?**

The words themselves cost almost nothing. The work they set off is the expense. In measurements on representative benchmark evals, adding "verify twice" raised the cost per case, meaning the cost of one eval task, by 48%. The increase came from duplicate lookups, where the same information was fetched again, and from re-deliberation over conclusions already reached. Treat that figure as the shape of result to expect. Your model, tools and tasks differ, so run your own eval with and without the line and compare both cost and quality before deciding whether it stays.